**I'm reading through Enrichley's tool names. Do the similar-company search and the people search each get their own preview tools?**

They do. In the Enrichley plugin for Claude, Company Lookalike, which finds similar companies, and People Search, which finds decision-makers, have parallel sets of three tools each. The create-discovery tools are `enrichley_create_company_lookalike_discovery` and `enrichley_create_people_search_discovery`. The preview tools are `enrichley_preview_company_lookalike` and `enrichley_preview_people_search`. The paid-preview confirmation tools are `enrichley_confirm_paid_company_lookalike_preview` and `enrichley_confirm_paid_people_search_preview`. On pricing, Enrichley says that previews are free within your free allowance.